# Glossary: five terms for running Claude Fable 5.2 on the Claude API

**Effort.** A setting that determines how much Claude Fable 5.2 thinks and how many tokens it spends. The levels, from lowest to highest, are `low`, `medium`, `high`, `xhigh` and `max`.

**Default effort.** On the Claude API, Claude Fable 5.2 defaults to `high`. That level is also the recommended starting point, since it delivers most of the capability gain. Gains beyond it are uneven and vary by task, so test a move in either direction against your own evals.

**Top levels (`xhigh` and `max`).** On Anthropic's internal coding evaluations, `xhigh` lifted scores slightly while consuming many more tokens. Keep it for your hardest long-running coding and agentic work, and only where you have measured a benefit. Turns at `max` are slow and use many more tokens than turns at `xhigh`. The `max` level exists to measure the model's ceiling or to serve the rare task where time and tokens don't matter. Open-ended problems, such as mathematics and scientific discovery, are its most reasonable use.

**Per-message effort.** A beta feature that changes the effort level inside a conversation while keeping the prompt cache. It requires the `mid-conversation-output-config-2026-07-01` header and isn't offered on every platform. A typical use is planning and iterating at `medium`, then raising effort for the long, unattended part of the job.

**Prefix check.** A check on requests to Claude Fable 5.2 that returns a 400 error when a request fails it. A stored conversation can fail it if it is resumed after `system`, `tools` or an earlier message was changed. New instructions for a conversation in progress belong in the newest turn. Where mid-conversation system messages are available, appending a system message to the conversation is the alternative.